A developer evaluating workplace tools for her engineering team wants to know what actually happens, technically, after someone says "looks good" to an AI-written team message. In the partner-built Slack plugin from the GitHub repository anthropics/knowledge-work-plugins, the `draft-announcement` command names two tools that Claude uses in order once the user has approved the text:

```
slack_search_channels
slack_send_message_draft
```

The first, `slack_search_channels`, finds the ID of the target channel, the channel where the announcement is meant to be posted. With that ID in hand, Claude uses `slack_send_message_draft` to create the draft in Slack. The order is fixed in the command: approval comes first, the channel lookup second, and the draft creation last. Neither call is made while the wording is still under review.